**What base styles should go on the outermost wrapper of my MCP App so the text and background match Claude?**

Claude's design guidelines for MCP Apps show an app container that uses four host tokens, the CSS custom properties that the host client provides automatically:

```css
.my-app {
  background: var(--color-background-primary);
  color: var(--color-text-primary);
  font-size: var(--font-text-md-size);
  line-height: var(--font-text-md-line-height);
}
```

The primary background pairs with the primary text color, and both adapt to light and dark mode on their own. For type, the medium text size (`16px`) goes with the matching medium line height (`1.4`).